**When Claude can't act on a localhost page in Cowork or chat**

If Claude, working in the desktop app's Cowork or chat, can't apply its tools to pages in the built-in browser, even one served from localhost, the organization may have restricted it. The managed setting with this effect is `browserExternalPageTools` with the value `"disabled"`. The exemption for local dev server previews belongs to the Code tab and doesn't carry over to Cowork and chat. Only the Claude desktop app reads this key.